Claude Managed Agents carries beta status on two platforms, the Claude API and Claude Platform on AWS, and its beta header is `managed-agents-2026-04-01`. The supported models span several families and versions. Among them are `claude-fable-5-2`, `claude-mythos-5-2`, `claude-opus-5-6`, `claude-sonnet-5-6`, and `claude-haiku-5-5`. Older models are on the list too, such as `claude-opus-4-5-20251101`, `claude-sonnet-4-6`, and `claude-haiku-4-5-20251001`.